The setup step of the Claude Cookbook Wolfram Alpha recipe (April 3, 2024) prepares a Python environment for giving Claude a Wolfram Alpha tool. It imports `json`, `urllib.parse` and `requests`, pulls the `Anthropic` class from the `anthropic` package, builds an API client with no arguments, and names Claude's model in a constant set to `claude-haiku-5-5`.

```python
import json
import urllib.parse
import requests
from anthropic import Anthropic

client = Anthropic()
MODEL_NAME = "claude-haiku-5-5"
```